**Is waiting for `keepAlive` enough to clean up sensitive MCP task data?**

*Task results expire after `keepAlive` anyway, so I figured my client never needs to delete anything, even if a task holds sensitive data. Correct?*

No. SEP-1686, the Model Context Protocol Tasks proposal created 2025-10-20, says requestors SHOULD delete tasks containing sensitive data promptly, with a `tasks/delete` request, and not depend only on `keepAlive` expiration. `keepAlive` is the time in milliseconds that results are retained after completion. The receiver MAY override the duration you asked for, `null` means unlimited retention, and after the period elapses the receiver MAY delete the task but is not required to. Receivers may also reject a delete request or not support deletion. SEP-1686 is a historical record of the experimental tasks feature in the `2025-11-25` specification.